# Worked example: moving a Claude Code release gate into managed settings

An insurer releases its customer portal to dev, staging and production through MCP tools, with one server per environment and a `release` tool on each. A bash script, `release-gate.sh`, runs as a `PreToolUse` hook before each release: it allows dev, asks for staging, and requires an approved change ticket for production. The hook began in the repo's `.claude/settings.json`.

The platform team now sets `allowManagedHooksOnly` in managed settings, the Claude Code policy it deploys by mobile device management (MDM) or the admin console. From then on, hooks in user, project and local settings don't run. Only managed hooks, Agent SDK hooks and hooks from plugins that the managed settings force-enable remain, so the repo's gate would go silent. The team defines it in the managed `hooks` block:

```json
{
  "allowManagedHooksOnly": true,
  "hooks": {
    "PreToolUse": [
      {
        "matcher": "^mcp__.*__release$",
        "hooks": [
          { "type": "command",
            "command": "/opt/example-corp/claude-hooks/release-gate.sh",
            "args": [],
            "onFailure": "block" }
        ]
      }
    ]
  }
}
```

The script moves to an absolute path in a folder that only an administrator can write to. Had it stayed under `${CLAUDE_PROJECT_DIR}`, an engineer could edit their checkout's copy to allow every call.

Delivery takes two parts. The admin console can carry the `hooks` entry but not the script file, so MDM installs `release-gate.sh` on each machine.

Suppose one laptop never received the script. Because `onFailure` is `block`, Claude Code blocks the release when the script can't start, and does the same on a timeout or an unexpected exit code. This key requires Claude Code 2.1.295 or later. On Windows outside WSL, this script can't start, so every release there is blocked.